Default effort differs among the Claude models measured on Anthropic's internal agentic-coding benchmark. Effort is a Claude Platform lever that exchanges cost for intelligence, and it is chosen per request. Claude Opus 5.5 defaults to `medium`. Claude Sonnet 5.5 and Claude Fable 5.1 both default to `high`, and Claude Fable 5.2 defaults to `high` on the Messages API.